**Letting your own command win over Claude Code's built-in one**

Renaming isn't required when Claude Code's built-in commands override a skill or command you already created. Three steps hand the name back to you. Delete whatever `skillOverrides` entry disables your command, switch off the built-in side through settings, and finish with a restart. The switch is either `CLAUDE_CODE_DISABLE_SHIP`, which covers both commands from v2.1.331, or a `skillOverrides` entry setting `ship-local` to `off`, which covers only `/ship` from v2.1.333. This procedure applies to custom commands called `/ship` or `/steward`.